**Questions and answers on how the Claude Code effort level works**

The answers here draw on Lydia Hallie's July 7, 2026 article on claude.com, which covers Claude Code's model setting and its effort level, the control over how much work Claude does for each turn.

*How does the model learn which effort level was chosen?*
The level is sent as part of the request, right alongside the prompt. The model responds to it as one more input, the same way it responds to prompt text.

*Why does the model know what to do with that input?*
It was trained to understand how to behave at each effort level. The learned behavior is baked into its frozen weights, the numbers fixed at training time.

*What does the level set?*
It sets how thorough and certain Claude needs to be before it considers the task done, and it is taken into account on every turn. Hallie illustrates this with the same prompt at two levels, where the high-effort path uses roughly 7x more tokens and arrives at a higher-confidence answer.

*Does higher effort lock Claude into a long plan?*
No. Claude often opens with a plan at higher effort levels, and the level influences that plan's depth and breadth, but the plan is not frozen in place. Results from each action lead Claude to revise how far it has progressed and how certain it is of the accumulated result.

*Should effort be adjusted for every task?*
Hallie advises against that. Her recommendation is to start from each model's default effort level and tune it as a general preference based on one's type of work. For the model setting, she suggests smaller models for more routine tasks and larger ones for more complex or ambiguous tasks.